**Surely Claude Code knows that `your-org/your-marketplace` and its clone URL are one repository? One allowlist entry should cover both.**

It doesn't treat them as one on the allowlist. In the managed `strictKnownMarketplaces` setting, which lists the plugin marketplace sources users may install from, an entry for `your-org/your-marketplace` leaves out a `git` URL that clones the identical repository. Small URL differences count too: a trailing slash, a `.git` suffix, or `ssh://` where the entry has `https://` each make a different value.

So find out how your developers actually add the marketplace. If they add it from more than one source, the allowlist needs a separate entry for each of those sources.